`OTEL_LOG_ASSISTANT_RESPONSES=1` adds assistant response text to Claude Code's OpenTelemetry export, which by default records only response length. The text goes to the OTel endpoint you configure and never to Anthropic. When the variable is unset, `OTEL_LOG_USER_PROMPTS` serves as the fallback, so set `OTEL_LOG_ASSISTANT_RESPONSES=0` to get prompt content without response content in events. The variable doesn't govern `response.model_output` on the `claude_code.llm_request` span: under detailed beta tracing, that attribute follows `OTEL_LOG_USER_PROMPTS`.